**Surely the Claude API strips out links the model wrote before trusting my tool's output as a web fetch source?**

It doesn't. With default settings, a client-side tool result (output from a tool that your application runs) is an accepted place for the web fetch tool to find URLs, even when that output repeats Claude's own text. Suppose Claude writes code that prints a URL and your tool returns the printout: that URL is now fetchable. The same happens with a command that prints its input, or an error message that quotes the input it received. To close this route, add the optional `url_sources` parameter to the web fetch tool definition. Its `client_tool_results` key can exclude particular tools by name or turn off all client-side results as a source.